Most new agents in Claude Managed Agents need no deliberation over the model, because the default choice is `claude-opus-5-6`. One kind of job changes the recommendation: work that is long-horizon and among the hardest an agent is given. For that case the agent config names Claude Fable 5.2, whose model ID is `claude-fable-5-2`.